**Our session died almost right away with a message about not being able to "reach the self-hosted agent proxy at" some host. What is the runner doing there?**

That is a check the runner makes before every session. A runner that has been given the self-hosted Agent Proxy's address spends 5 seconds trying to connect to the proxy and complete a TLS handshake. If it can't do so in that time, it fails the session. The failure message contains `reach the self-hosted agent proxy at`, the proxy's host and port, and the reason. Read the reason first, because it decides what to check: a connection failure, a certificate or TLS handshake failure, or a problem with the runner's own certificate authority (CA) or client certificate files.